Before a client meeting, an agency account manager needs a livelier revenue slide, a chart, and the agency's mark on every page. She normally screenshots charts and pastes the logo onto slides one by one.

Claude's file creation feature, which creates and edits files directly, covers all three jobs. Claude can make a GIF, such as a graph of revenue growth based on her Excel file, and put it into her presentation. It can batch add images to a range of file types, so she uploads her slides and gets watermarked versions back to send to clients. It can also draw graphs with matplotlib, a plotting library, from a prompt like this:

```
Plot monthly revenue for Q3 2024 using matplotlib. add a trend line and highlight the highest month.
```